Survey results leave a polling company through a `deliver_dataset` tool, and Claude fills in its `destination_url` argument from whatever the client thread says. The agent compiles datasets with async tools on the Claude Messages API, where a slow call is answered with `status: "running"` and its real result is sent later.

A URL, payee or address for a risky step shouldn't be used straight from Claude's call, because text from outside sources can carry instructions that try to redirect Claude. Two designs fit. The tool can take an ID and look the value up in the application's records, or it can accept the value and check it against a list that the application keeps:

```python
# Option 1: look it up
url = clients.delivery_url(client_id)

# Option 2: check it
if destination_url not in known_delivery_urls:
    return "failed", "Destination is not on the list."
```